Support tickets keep reaching Fatima, who looks after a virtual real-estate tour site: some visitors join, see the agent on screen, and hear nothing at all, with no hint on the page about why.

One cause worth checking is the browser itself. The event-handling guide for the Zoom Video SDK for Web, part of the partner-built Zoom plugin in Anthropic's knowledge-work-plugins repository, says applications should handle `auto-play-audio-failed`, because the browser may block audio autoplay. The event belongs to the Audio category and fires when that block happens. In the guide's example class, the handler takes no payload and logs a message that points to the response, a button for enabling audio. Fatima can register a listener of the same kind and put her button logic in place of the log line:

```javascript
client.on('auto-play-audio-failed', () => {
  console.log('Auto-play blocked - show enable audio button');
});
```